The beta header `output-300k-2026-03-24` raises the output limit to 300k tokens on the Message Batches API.

```
output-300k-2026-03-24
```

Nine models support it: Claude Haiku 5.5, Claude Opus 5.5, Claude Opus 5, Claude Opus 4.8, Claude Opus 4.7, Claude Opus 4.6, Claude Sonnet 5.5, Claude Sonnet 5 and Claude Sonnet 4.6. Claude Haiku 4.5 is absent from the list; its listed max output is 64K tokens on the synchronous Messages API.